**Q: I read that time in mods API calls doesn't count toward a hook's execution limit in Claude Code. So can my `ui.render` hook wait on them as long as it likes?**

No, waiting has its own limit for two hooks. A `ui.render` hook, which returns the tree of elements a mod draws, may wait on mods API calls for up to 30 seconds for one event. A `plugin.register` hook may wait for up to 10 seconds, and time spent in `$.ui.ask` isn't counted toward those 10 seconds.

Both the 30-second `ui.render` limit and the `$.ui.ask` exemption require Claude Code v2.1.326 or later. Claude Code skips a hook that exceeds a time limit, so keep the total wait for one event under these figures.